# Timeline: what runs at deploy time and what runs when a request arrives

A service built on Claude Managed Agents with the TypeScript SDK has two clocks. Some work happens once during setup, and other work happens for every user request.

## During setup

Agents and environments are provisioned here. The recommended route is to keep their definitions as version-controlled files and sync them with `ant apply`. In that arrangement the `ant` CLI owns the *control plane*, meaning the creating and updating of agents and environments.

When provisioning must be programmatic, SDK calls such as `client.beta.environments.create` and `client.beta.agents.create` do the job, still in setup:

```typescript
const agent = await client.beta.agents.create({
  name: "Coding Assistant",
  model: "claude-opus-5-6",
  tools: [{
    type: "agent_toolset_20260401",
    default_config: { enabled: true, permission_policy: { type: "auto" } },
    configs: [
      { name: "web_fetch", enabled: false },
      { name: "web_search", enabled: false },
    ],
  }],
});
// save the agent's ID
```

The agent persists after this call and is reusable and versioned, so its ID is saved.

## On each request

Application code owns the *data plane*: it starts sessions that point at the saved agent.

```typescript
const session = await client.beta.sessions.create({
  agent: { type: "agent", id: agent.id, version: agent.version },
  environment_id: environment.id,
  async_tools: { type: "enabled" },
});
```

`agents.create` has no place at this stage; the same stored ID serves every session.

## While the session runs

Because this agent uses the `auto` permission policy, a tool call can pause for approval. If no person is watching, the application answers `deny`, and it never answers `allow` to every paused call.